**`citations` is set per block, not per request**

In the Claude API, `"citations": {"enabled": True}` (Python syntax) applies to a single document block, the part of a message that carries a PDF or plain text. No request-wide switch for citations exists. A request that includes a returns policy and a warranty as two document blocks therefore needs the field written on both. The setting must also be consistent: the API returns an error when citations are enabled on some blocks and not on others.